**Writing, recording and storing a Claude Code prompt: three concerns compared**

The second of Adam Ward's best practices for Claude Code, "Write instructions in plain language and version each document," touches on three separate matters. Ward, a field marketer at Anthropic, set them out on August 24, 2026, drawing on the prompt that generates his weekly personalized digest for sales reps.

| Concern | Ward's approach | Reason or trigger he gives |
|---|---|---|
| How the instructions are written | Use plain language, as when briefing a new colleague. | He says that with such a briefing "Claude will do the rest." |
| How changes are recorded | Tell Claude to save each update as a numbered version with a one-line note of what changed. | You keep a record of the prompts that produced each past run. |
| Where the document lives | His team began in a shared Google Doc and later moved to GitHub. | More people needed to edit it. |

The first two rows are recommendations to anyone starting out. The third row is a report of what Ward's own team did. Their prompt is a markdown file, and his colleagues run it for their own segments.

Versioning and location answer different questions. The numbered versions and their one-line notes show which wording stood behind a given past run, and Claude writes them on the user's instruction. The switch from Google Doc to GitHub came about for another reason, which was the growing number of people editing the document.